The git rules in the Claude Code Migration Kit's `settings.json` deny mutating git commands and leave read-only ones allowed. The kit explains that one agent running `git reset` or `git checkout` in a shared worktree destroys the in-flight work of every other agent in that worktree; with sixteen agents sharing it, one reset destroys fifteen agents' work. The commands `git status`, `git diff` and `git log` stay available because reviewers use them as evidence.